**`TRANSPORT` and `PORT` in the mcp-builder example server**

`TRANSPORT` is the environment variable that selects how the example MCP server runs in the mcp-builder skill's Node/TypeScript guide (anthropics/skills, only for projects already on v1 of `@modelcontextprotocol/sdk`). It defaults to `stdio`, and the value `http` starts streamable HTTP instead:

```typescript
const transport = process.env.TRANSPORT || 'stdio';
if (transport === 'http') {
  runHTTP().catch(error => {
    console.error("Server error:", error);
    process.exit(1);
  });
} else {
  runStdio().catch(error => {
    console.error("Server error:", error);
    process.exit(1);
  });
}
```

In HTTP mode, the `PORT` variable gives the listening port, and 3000 is its default.